The whole moderation task travels in one piece in Anthropic's Python examples for the Claude API. Instructions, the comment, the unsafe categories and the JSON format are all part of one string, `assessment_prompt`, sent as the content of the only `"user"` message. With `max_tokens` set to 200 and the Haiku model `claude-haiku-4-5-20251001` picked to keep costs lower, the request goes out through `client.messages.create`:

```python
client = anthropic.Anthropic()

response = client.messages.create(
    model="claude-haiku-4-5-20251001",  # Using the Haiku model for lower costs
    max_tokens=200,
    messages=[{"role": "user", "content": assessment_prompt}],
)
```